**My understanding is that the Carta integration for Claude only looks up cap table records and can't model anything. Correct?**

No, it covers modeling as well as lookup. For Carta's cap table customers, the listing on the Claude marketplace names three kinds of data they can pull through the integration: cap table ownership, 409A valuations and stakeholder details. It then adds two kinds of analysis, which are modeling pro-forma rounds and analyzing exit scenarios. A cap table customer could therefore retrieve current ownership in Claude, model a hypothetical financing round, and examine an exit scenario in the same workflow.